A platform engineer, Ravi, has been hand-labeling large or dangerous-looking pull requests so they get extra reviewers. He wants that automated, and he would also like lighter review whenever the test suite is green.

Claude Approvals, the GitHub pull request check in public beta for Team and Enterprise plans as part of Claude Ship, handles the first wish. A rule in its policy file, `.claude/approvals.yml`, can carry a condition. The condition can read facts about the pull request, such as how many lines changed, who opened it, and which branch it targets. It can also read a classifier's answer, which is a model's judgment on a question such as how risky the change is.

The second wish is out of reach, because a condition can't read CI results. Ravi should keep CI as its own required check in GitHub.